Dmitri maintains a script that lists the compliance flags attached to his organization. The list only ever grows, because the script notices flags being added and never notices them being taken off.

The missing half is the `org_taint_removed` activity in the Compliance API. It records that a compliance marker, called a taint, was removed from an organization. He can request these events from the activity feed:

```
GET /v1/compliance/activities?activity_types[]=org_taint_removed
```

The `taint` field names the marker that was removed, for example the HIPAA marker, which lets the script match the event to an entry on its list and drop it. That field is an optional string and may be null, so he logs such events for a manual look.